A data analyst named Tomás downloaded the output of a group of survey-summary requests that he had sent to Claude together. He passed the whole download to his JSON parser as one document, and the parser complained about extra content after the first object.

The cause is the format of the Claude API's Retrieve Message Batch results endpoint, `GET /v1/messages/batches/{message_batch_id}/results`. It returns a `.jsonl` file in which every line is its own JSON object, holding the result of one request in the Message Batch. The return type, `BetaMessageBatchIndividualResponse`, describes a single line of that file. It does not describe the response as a whole. Tomás should parse line by line, as in this plain Python:

```python
import json

with open("results.jsonl") as f:
    results = [json.loads(line) for line in f if line.strip()]
```